`--renew-before=720h` turns `setup renew-cert` into a no-op whenever the existing server certificate has more than 30 days of validity remaining. `setup renew-cert` is the renewal subcommand of the setup component for MCP tunnels, which are in research preview on Claude Platform. Because early runs do nothing, the command with this setting is safe to run on a fixed schedule:

```bash
docker compose run --rm setup renew-cert --output=dir:/path --renew-before=720h
```